**Our router starts a task on Claude Fable 5.1, then hands the transcript to a cheaper model. Does the second model see the thinking?**

Most likely it doesn't. Claude Fable 5.1's thinking blocks, which carry its reasoning, are bound to the model that produced them. Only three other models can read them: Claude Mythos 5.1, Claude Fable 5.2 and Claude Mythos 5.2. Any other model drops the blocks.

A handoff to Claude Opus 5.6, or back to Claude Fable 5, therefore continues without that reasoning. Handing off to `claude-fable-5-2`, which has a lower per-token price than Claude Fable 5.1, keeps the blocks readable on the Claude API and, where offered, Google Cloud Vertex AI. The two Mythos models are open only to verified organizations. This binding was one of three breaking changes from Claude Fable 5.